# Design note: levels of control over Claude's web browsing

This note covers Claude Team and Enterprise plans, where the organization chooses which browsers Claude can use: the built-in browser in the Claude desktop app, the Claude in Chrome extension, or both. Several controls exist, and they differ in reach.

**Narrow: keep the browser, remove one approval choice.** **Skip all approvals** is an option that users can choose for scheduled tasks and the built-in browser. Turning off **Allow "Skip all approvals" mode** in **Organization settings > Capabilities** stops users from choosing it. This suits an organization that wants web tasks to continue with approvals in place.

**Broad: turn the built-in browser off.** The **Built-in browser** setting is on the same Capabilities page. Turning it off has these results:

- Users can't open the built-in browser, and Claude can't either.
- Claude in Chrome isn't affected, so this setting alone doesn't end Claude's browsing where the extension is on.
- On the latest desktop app, the browser in Claude Code opens only local development servers.

The last result matters to developers. Opening an app served by a local development server remains possible in Claude Code's browser, while other sites do not open there. A decision made with chat users in mind therefore reaches engineering teams too.

**A second layer: managed settings.** Two Claude Code managed settings can also restrict or turn off the built-in browser. Anyone documenting the organization's configuration should record both places, the organization setting and the Claude Code managed settings, because the **Built-in browser** control alone may not explain what a user sees.